Suppose a borrower has a neighborhood tool lending library's permission screen open, the page where she lets Claude access her account through the library's connector. Before she clicks allow, someone tricks her browser into logging in to the wrong account, such as with an emailed sign-in link. The screen still shows her address while the session belongs to someone else.

Connectors that support signing in with Claude (beta) guard against this by putting the displayed account's ID in the permission form. When the form arrives, the authorization server compares that ID with the account that's logged in to this browser's session and continues only on a match. On a mismatch, it shows the login page, or shows the screen again for the logged-in account. The email address on the screen lets the borrower notice a wrong account.